**Avoiding Skill documentation for needs that never arrive**

Pages of instructions can be written for difficulties that Claude never has and for requirements that never show up. An author planning a PDF-processing Agent Skill, for example, might document many cases before checking which ones cause failures. Anthropic's authoring guidance prevents this by fixing the order: tests come first, and extensive documentation comes afterward. The Skill then addresses problems that have been seen in practice. This practice of building evaluations first applies to Agent Skills, the `SKILL.md` instruction packages that Claude loads when they are relevant.